The Terraform folder where you applied the setup file for Enterprise Frontier Safeguards (beta) customer-owned storage on Amazon S3 is also where the state lives, because the file has no backend block. Keep the whole folder, including these items:

```text
terraform.tfstate
.terraform/
.terraform.lock.hcl
```

If the state is lost, the next apply fails at the bucket. It keeps failing until you restore the state or run `terraform import` for the resources.